Something on your side has to pick up work when a Claude Managed Agents session targets a self-hosted environment, because Anthropic places that session in a queue as a work item. You can keep a process running continuously to serve the queue, or have webhooks trigger the process. Always-on and webhook-triggered are both ways of deploying self-hosted workers in the beta self-hosted sandboxes feature.